**Q: Is `maxTurns` how I tell Claude to try harder or ease off in the Claude Agent SDK?**

No, `maxTurns` (`max_turns` in Python) caps the number of turns. The setting for how much work Claude puts into its responses is the effort level, and the option for it is `effort`. That name is the same in TypeScript's `Options` and Python's `ClaudeAgentOptions`.

TypeScript also has `applyFlagSettings()`, a method on the object that `query()` returns, which applies settings at runtime in a session started with streaming input. It takes settings file keys rather than options fields, so the key there is `effortLevel`:

```typescript
await session.applyFlagSettings({ effortLevel: "high" });
```